Reviewing a sample configuration, the lead of a front-end team notices that the settings files for two JavaScript tools his team uses daily remain visible to Claude Code. Some teammates may have pasted registry passwords into them, and he asks whether this is an oversight.

It is deliberate. The HIPAA settings example in the anthropics/claude-code repository does not hide the Yarn and Bun configuration files as shipped, because those tools can't start when the files are hidden. The files are:

```
~/.yarnrc
~/.yarnrc.yml
~/.bunfig.toml
```

The README gives two pieces of advice. Registry tokens should be kept in the hidden variables instead of in those files. The organization should also check that no token sits in any of the three on its computers. The team lead has each developer open the files and move out any token found there.